**I'm switching to a totally different task in Claude Code, but I might need this conversation again next week. Can I start fresh without losing track of it?**

Yes. Run `/clear` between unrelated tasks, so the next task doesn't keep paying for the previous one's history. Otherwise Claude re-reads that old conversation on every turn, and it counts toward your usage.

In the terminal, you can add a name to the command:

```
/clear oauth-migration
```

The name goes to the session you're leaving, not the new one. When you want that work back, look for `oauth-migration` in `/resume`.